**`error.details.error_code`**

`error.details.error_code` is the location in an error response body where the Claude API's beta `POST /v1/messages/count_tokens` endpoint puts its endpoint-specific error codes. Values such as `tool_name_conflict` (HTTP 400) or `enforced_spend_limit_reached` (HTTP 429) show up there. These codes are not the only failures possible: like any method of the API, token counting can also return the general HTTP errors.